`max_list_cost` carries the spending cap inside the `budget` of the Field monitor deployment for Claude Managed Agents. The budget has `type: limit`, and `max_list_cost` pairs `currency: USD` with `amount: "500"`, a quoted string. A Managed Agents budget amount is expressed in cents, so this setting means $5, not $500.

```yaml
budget:
  type: limit
  max_list_cost:
    currency: USD
    amount: "500"
```